**Bug reports land in our Slack all day. Can someone hand one to Claude Code right from the chat? Does it work on any plan?**

You can route tasks to Claude Code from team chat, but not on just any plan: this is available on Team and Enterprise plans. Mention `@Claude` in Slack along with a bug report, and you get a pull request back.

For example, a teammate who spots a bug can describe it in a Slack message that mentions `@Claude`, and the task goes to Claude Code, which returns a pull request. Claude Tag is the name of the option that routes bug reports from Slack to pull requests.